**Read-only attributes of `anthropic_beta_bedrock_memory_store`**

The `anthropic_beta_bedrock_memory_store` data source belongs to the Anthropic Terraform provider (public beta) and retrieves a memory store, a named container for agent memories on Amazon Bedrock. Its schema defines ten read-only attributes at the top level. Two of them, `backend` and `created_by`, have nested schemas, `metadata` is a Map of String, and the other seven are Strings.

```
archived_at
backend
created_at
created_by
description
id
metadata
name
resource_arn
updated_at
```